A graduate student starts a script that asks Claude for a spreadsheet, a slide deck and a report. A minute passes with the files unfinished, and he wonders whether to kill the process.

He is running the automated reporting pipeline from the Claude Cookbook notebook "Claude Skills for financial applications" (October 15, 2025), and a one-minute wait is well within the expected time. The pipeline chains three Claude Skills, which are Anthropic's capabilities for creating Excel, PowerPoint and PDF files. It runs Excel analysis (`xlsx`), then a PowerPoint summary (`pptx`), then PDF documentation (`pdf`). The notebook expects the complete three-step run to take 2-3 minutes in total.

That estimate belongs to this example, which is written in Python, needs Anthropic SDK 2.0.0 or later, and sets `claude-sonnet-5-5` as its model. The script prints a line with token counts after each step, so he can watch its progress.